**Before and after output is identical: two possible readings**

A patch stops a size cap from dropping media out of earlier turns, a history edit that invalidates `thinking` blocks on Claude API models with preserved thinking, such as Claude Mythos 5.1. Yet `prefix_diff.py` prints the same lines as before. Perhaps the size cap was never the cause. Or perhaps no replayed conversation ever reached the cap, in which case conversations that do reach it must be added, and nothing broader may be claimed for the patch meanwhile. The first reading is a wrong diagnosis and the second is a miss.